Workers run the built-in tools of a blank agent, such as `bash`, on self-hosted Claude Managed Agents. A session should therefore use an environment that a worker is polling. If none is, the first tool call doesn't proceed until a worker runs it. Administrators create environments, and in the server's browser console they can view an environment's workers on its **Workers** tab.